**What an availability of 118% means**

An availability of 118% can appear when a machine runs unscheduled overtime, so that its run time exceeds planned production time. Capping the figure at 100% would conceal two things at once: the overtime itself and the problem with how the schedule is defined. The value is better treated as a finding about the schedule definition and reported as it stands, which is what the OEE reference of Claude for Manufacturing's `daily-production-report` skill tells Claude to do.